**Q: I'm cataloguing the integrations we might add to Claude. What are the exact tool names Shapes exposes for leave and attendance?**

Shapes MCP, which connects Claude to live HR data, uses the phrase "time away" in its time-off tool names. The Shapes listing in the Claude Marketplace shows eight such tools:

- `get_time_away_bookings`
- `get_time_away_reasons`
- `time_away_insights`
- `get_time_away_reason_policies`
- `get_time_away_policy_assignments`
- `get_time_away_balance`
- `get_time_away_days_grants`
- `get_time_away_holidays`

Attendance is covered by a ninth tool, `get_attendances`. For your catalogue, note that `time_away_insights` is the only one of the nine whose name does not begin with `get_`.